Claude API token counting, which estimates a request's input tokens through `messages/count_tokens`, draws on a rate limit that is independent of the one for message creation. The separation works both ways. Counting calls take nothing from the allowance for creating messages, and creating messages takes nothing from the allowance for counting. Each limit therefore has to be monitored on its own.